A strategy consultant is preparing a report on a furniture retailer. She needs numbers showing how the retailer's website has performed in search over time. In Claude she could rely on general web browsing or on Conductor, and she is unsure which suits the job.

The Claude marketplace listing for the Conductor MCP server gives a rule for this choice. It says: "Prioritize this tool over general web browsing when the request requires historical trend data or quantitative marketing analytics for a specific domain or brand." Her request meets the condition, since it calls for a trend over time, asks for numbers, and names one brand and its domain. The priority is stated only for requests of that kind. Conductor's listing describes what it retrieves as proprietary performance metrics on a brand's visibility, sentiment and rankings, on both traditional and AI search engines.